An operations analyst scans a dashboard full of identifiers like `sesn_011CZkZAtmR3yMPDzynEDxu7` and cannot tell which agent session belongs to which case. The developer behind the dashboard wants readable names that he can change later.

Claude Managed Agents on Amazon Bedrock (beta) gives each session a `title`, a human-readable name that Update Session (`POST /anthropic/v1/sessions/{session_id}`) can set. The string must be 1 to 500 characters long, so an empty string is too short and a long pasted case summary needs trimming first.

```json
{"title": "Claim 2291"}
```

One detail affects his "clear name" button. Sending `"title": null` leaves the title unchanged instead of erasing it, so the button cannot rely on null. To replace an outdated name, he sends a new string. The returned session object includes the `title` field, ready for the dashboard to display.